A student teacher has access to a few of her mentor's Padlet boards and none of the rest. Before adding the Padlet connector to Claude, she asks whether it could open boards she was never given, or alter things she isn't allowed to alter.

According to the connector's listing in the Claude marketplace, it cannot. All actions run against the authenticated user's Padlet account, meaning the account she signs in with, and they respect Padlet's permission model. The listing says the connector "can only see and change what the signed-in user could see and change in Padlet itself."

Her reach through Claude therefore matches her reach in Padlet. A board hidden from her account stays hidden from the connector, and content her account cannot edit stays unchanged.